**The effort parameter and its SDK spellings**

Effort is the primary setting for how much thinking Claude Opus 5.6 does. Its default is `medium`, which is also the level recommended as a starting point on the Claude API. The parameter's name varies by SDK language:

| Where | Name |
| --- | --- |
| API field | `output_config.effort` |
| Java, PHP | `outputConfig.effort` |
| C#, Go | `OutputConfig.Effort` |

Other levels, including `low`, are worth testing on the application's own tasks.